**Deployments in Claude Managed Agents**

Claude Managed Agents, a beta of the Claude API, distinguishes an agent from a deployment. A deployment is a configured instance of an agent. It binds that agent to everything needed to run it autonomously: an environment, credentials, initial events and, optionally, a schedule. Because the schedule is the optional part, a deployment does not need one.

To look at one deployment, a client calls the Get Deployment endpoint:

```
GET /v1/deployments/{deployment_id}
```

The call retrieves a single deployment and returns it as a `BetaManagedAgentsDeployment` object. A sample 200 response, for a deployment named "Daily order report", carries fields that can be read in four groups.

- **Identity:** `id` (for example `depl_011CZkZcDH3vPqd7xnEfwTai`), `type` (the value `"deployment"`), `name`, `description` and `metadata`.
- **What the deployment binds together:** `agent`, `environment_id`, `vault_ids`, `initial_events`, `resources` and `schedule`.
- **Other settings:** `budget` and `async_tools`, the latter shown as `{"type": "disabled"}`.
- **State and timestamps:** `status` (shown as `"active"`), `paused_reason`, `archived_at`, `created_at` and `updated_at`.

In the sample, `paused_reason` and `archived_at` are both `null`, `resources` is an empty array and `metadata` is an empty object. The second group lines up with the definition: `agent` names the agent being instantiated, `environment_id` names its environment, and `initial_events` and `schedule` hold the events and schedule bound to it.